Suppose a schema gives a quantity field a `minimum`, and the parsed result from Claude holds a smaller number without any error being raised. In the Claude TypeScript SDK, this can happen with structured outputs (responses shaped by a JSON schema) because `minimum` is a constraint the API doesn't support, and the plain-schema helper never validates the response. That helper is `jsonSchemaOutputFormat()`. Its default schema transformation is identical to that of the Zod helper, `zodOutputFormat()`, yet only the Zod helper validates the returned value.

```typescript
import { jsonSchemaOutputFormat } from "@anthropic-ai/sdk/helpers/json-schema";

const format = jsonSchemaOutputFormat(schema); // transforms, does not validate
```